**Comparing your step list with Claude's, then saving it**

Writing out a repeated workflow yourself before involving Claude leaves you with two versions to set side by side. After your solo list is done, Claude breaks down the identical workflow, you reply to its questions, and you look at where the lists differ. When the resulting table is correct, you stay in that chat and write: `Save the table in my folder as a file called "workflow steps."` This sequence is the exercise in "Break a workflow down into steps," part of Claude Academy's AI Fluency for Scientists (beta).